Graphite text on a cool grey background is how an HTML page from the Claude for Manufacturing plugin appears in light mode. The graphite is `--ink: #1A1D21` and the grey is `--paper: #F2F3F5`. Cards sitting on that background use `--paper-raised: #FFFFFF`, and hairline borders use `--line: #D6D9DD`. Drawing blue, `--accent: #1F5C8B`, is the primary accent, while pills and highlights take the tint `--accent-soft: #E4EDF4`. These CSS custom properties are design tokens from the plugin's artifact style guide, `shared/artifact-style.md`.